# Decision guide: where will a Claude Code background session write?

Claude Code normally moves a background session, dispatched from agent view (research preview) or started with `claude --bg`, into a separate git worktree before it edits files. Use these cases to decide what, if anything, to configure.

**Your project is a git repository and worktrees suit it.** Leave the default in place. Claude still skips the worktree in these situations:

- You sent an already open session to the background with `←` or `/background`. It goes on editing where it was working.
- The session is already in a linked git worktree.
- The target file lies in a linked git worktree, for instance one that the session or its subagent made with `git worktree add`.
- The write goes outside the working directory.

**Your project is a git repository but worktrees are impractical.** Turn isolation off by setting `worktree.bgIsolation` in the project's `.claude/settings.json`:

```json
{
  "worktree": {
    "bgIsolation": "none"
  }
}
```

With this value, background sessions change your working copy directly and don't move into a worktree first.

**Your project uses another version control system.** Configure a `WorktreeCreate` hook, and Claude isolates edits just as it does under git. Should the hook fail in a directory that isn't a git repository, Claude drops isolation for that directory and edits it in place.

**Your directory isn't a git repository and has no `WorktreeCreate` hook.** Claude skips the worktree here as well. Every session writes to the same working directory, unisolated from the others, so don't dispatch parallel sessions whose tasks touch the same files.